**Worked example: a `www.` redirect breaks a claude.ai connector**

A developer registers `https://example.com/mcp` as a custom connector on claude.ai. Connecting fails with "Authorization with the MCP server failed."

She starts with the message. Claude has three main errors for MCP connectors. "Couldn't reach the MCP server" means that the handshake didn't complete, and "Unexpected error while invoking tool" means that a tool call failed on a connected connector. The one she has points to an unfinished OAuth flow or to a server URL that redirects to another host. A redirect takes one command to test:

```bash
curl -sI https://example.com/mcp
```

The status is `301`, and the `Location` header is `https://www.example.com/mcp`. Her site canonicalizes the apex domain to `www.`, which is a different host.

That result accounts for the error. On a `301`, `302`, `307` or `308` to a different host, Claude follows standard HTTP client security behavior and drops the `Authorization` header. The `www.` host received an unauthenticated request and returned `401`.

She had tested earlier in MCP Inspector and corrected the URL there without thinking about it. Local clients such as MCP Inspector and the Claude Code CLI fail fast on a redirect, which exposes the mistake immediately. claude.ai instead follows the redirect without the credential, so the same mistake surfaces later and looks like an authorization problem.

The fix is to register the redirect's target, `https://www.example.com/mcp`, because that is the URL the server actually listens on. Geographic or region routing and vanity-domain-to-CDN redirects cause the same failure, and the same `curl -sI` check finds them.